Priya maintains a skill that formats invoices for her accounting firm's internal tools. Last week she published a revision with a broken template, and she wants that one revision gone while the skill and its other revisions stay in place.

The Claude API has an endpoint for this case, Delete Skill Version. It deletes one version of a skill, so the request names both the skill and the version in its path:

```
DELETE /v1/skills/{skill_id}/versions/{version}
```

Priya fills in `skill_id` with the identifier of her invoice skill and `version` with the version ID of the faulty revision, then sends the request with the HTTP method `DELETE`. If her request carried the `skills-2025-10-02` beta header, `version` would have to be the version's Unix epoch timestamp instead of its ID.